The Anthropic client SDK and cURL are the ways to call Claude Models on Google Cloud (Google managed), the offering that Google operates as part of Agent Platform. The SDK supports it through `AnthropicVertex` and that client's equivalents in other languages, and cURL sends requests to an Agent Platform endpoint URL. The `ant` CLI is not an option here, because it has no support for Claude Models on Google Cloud (Google managed).